The Fragua Data USA plugin in the Claude marketplace, which offers U.S. real estate market data, includes two components. One is a connector named Fragua Data Usa, which connects to apiv2.atlas-reanalytics.com. The other is a skill named fragua-data-usa, which answers questions about U.S. real estate markets and demographics with that connector. Both appear under "What's included" on the plugin's listing.